**Q: I want a history of how our contracted Claude seat count changed over the year. Can the Compliance API give me before and after numbers?**

It can, through the `subscription_quantity_updated` activity on `GET /v1/compliance/activities`. This type is recorded when the contracted subscription seat quantity is updated, and it has three numeric fields. `added_seats` is the number of seats the change added, `new_quantity` is the contracted seat quantity after the change, and `previous_quantity` is the contracted quantity before it. A trimmed record with illustrative numbers looks like this:

```json
{
  "type": "subscription_quantity_updated",
  "added_seats": 10,
  "previous_quantity": 40,
  "new_quantity": 50
}
```

Only `previous_quantity` is optional and nullable among the three, so your history needs to cope with entries that have no "before" figure.